**Is there a per-project off switch for the Claude Code extension? I use it a lot, but there's one VS Code workspace where I'd like it turned off.**

There is. With that workspace open, follow these steps:

1. Open VS Code's Extensions view.
2. Select **Claude Code**.
3. Open the dropdown on the **Disable** button.
4. Choose **Disable (Workspace)**.

This turns the Claude Code VS Code extension off for the current workspace and keeps it installed. The workspace option is in the dropdown, so open that menu instead of clicking the **Disable** button itself. You don't need **Uninstall** here, since that action removes the extension.